A graduate student has just installed a Claude plugin for computer vision datasets and is about to ask it to load her microscope images. Before typing the request, she wants to know whether installation is enough or whether something else has to be started first.

For the FiftyOne plugin from the Claude plugin marketplace, installation alone is not enough. The plugin requires the FiftyOne MCP Server, whose name is `fiftyone-mcp`, to be running for dataset operations. The plugin's 13 skills connect to that server, which belongs with FiftyOne, the open-source platform by Voxel51. So the student makes sure `fiftyone-mcp` is running and then sends a request such as "Import my dataset from /path/to/data into FiftyOne", with the path of her own image directory in place of `/path/to/data`.